**MCP tool `annotations` on a read-only search tool**

`annotations` is the part of a `registerTool` config that holds boolean hints about a tool. The Node/TypeScript guide in Anthropic's mcp-builder skill, which covers v1 of the MCP TypeScript SDK, sets four of them on its sample `example_search_users` tool, a search that does not create or modify users. Three are true (`readOnlyHint`, `idempotentHint` and `openWorldHint`), while `destructiveHint` is false.

```typescript
annotations: {
  readOnlyHint: true,
  destructiveHint: false,
  idempotentHint: true,
  openWorldHint: true
}
```